# How to adapt inference access in a third-party Claude Desktop deployment

Claude Desktop v2.110.0 (2026-09-15) added three settings for third-party (3P) deployments that affect how the app obtains credentials and where it sends requests. Use the steps that match your environment.

**1. Reuse one credential script.** The `inferenceCredentialHelper` setting names a credential helper script. To let a single installed script serve several environments, set `inferenceCredentialHelperArgs` to a list of arguments. The app passes them to the script in the order listed. If you leave the key unset, the script runs with no arguments, as it did before that release.

**2. Put your own gateway in front of Azure AI Foundry.** Set `inferenceFoundryBaseUrl` to route Foundry requests through a gateway or proxy that you run instead of the resource's own endpoint. The setting covers Chat, Cowork and Code. It takes the same value as Claude Code's `ANTHROPIC_FOUNDRY_BASE_URL`, so a team that already set that variable can copy the value across.

**3. Match the redirect host that your identity provider accepts.** Some identity providers accept only `localhost` in a registered redirect URI, while the app's default host is `127.0.0.1`. The release added `redirectHost` so that those organizations can complete browser sign-in, and it left the default unchanged. The field was added in three places:

* `bootstrapOidc`
* `inferenceGatewayOidc`, for interactive gateway sign-in
* `inferenceVertexWorkforceOidc`, for Vertex workforce sign-in

If your identity provider accepts `127.0.0.1` in the registered redirect URI, the default already fits and step 3 needs no change.